A function that slices a date range into ever smaller windows powers a hotel software vendor's backfill of staff Claude Code conversations. It crashes only when a slice shrinks to zero length.

The Compliance API's local session list, `GET /v1/compliance/apps/sessions/local` (Claude Enterprise only, sessions on users' machines), validates the time range. When a request has both a lower and an upper `created_at` bound, the upper must come after the lower, or the response is 400 Bad Request. One pairing tolerates equal timestamps: `created_at.gte` with `created_at.lte`.

```
created_at.gte=2026-07-01T00:00:00Z  created_at.lte=2026-07-01T00:00:00Z   accepted
created_at.gte=2026-07-01T00:00:00Z  created_at.lt=2026-07-01T00:00:00Z    400
```

Any combination involving `created_at.gt` or `created_at.lt` needs a strictly later upper bound. The slicer should skip zero-length windows, or use the two inclusive filters when it means a single instant.